**Using `trigger.category` to check a charge**

`trigger.category` is the field to consult when deciding whether an early refusal cost money. It sits on the `fallback` block that comes after a declined attempt in server-side fallback, the Claude API beta that retries refused requests on another model. An attempt that declined before any output is billed only in the billed categories, so compare this value against them. The attempt's token counts in `usage.iterations` cannot settle the question, since a declined attempt reports them whether or not it is billed.